**Spend limits for Claude Approvals**

**Organization settings > Usage** (claude.ai/admin-settings/usage) holds three limits that cap Claude Approvals spending, and setting them takes an Owner role:

* The organization's spend limit for usage credits covers Approvals.
* Code Review's spend limit covers a policy's reviews together with Code Review's other reviews. Under **Services**, open the **Claude Code Review** row's menu and select **Edit spend limit**.
* The classifier runs' spend limit is set the same way from the Approvals row, which has no limit when it appears.

An organization billed by a reseller asks the reseller for a limit.